**Q: Two of my Claude Code plugins complain about dependencies that I know are installed. One says "is disabled" and the other says "Requires ... installed". Are these the same problem?**

They're different, though in both cases the dependency is present.

`Dependency "<dep>" is disabled` means the dependency is installed but turned off. Enable it, or uninstall the plugin that needs it.

`Requires "<dep>" <range>, installed <version>` is about versions. The plugin declared a range of acceptable versions, and the installed dependency falls outside it. Update the dependency to a version within the range, or uninstall the plugin. The message shows both the required range and the version you have, so you can compare them directly.